A documentation site uses an agent to fix broken links. The agent clones the repository and commits its changes, but nothing reaches the remote. The maintainers want its work to land on dedicated branches, away from the main one.

On a self-hosted Claude Managed Agents server, agents can't push until `git.allowed_push_refs` (`CMA_GIT__ALLOWED_PUSH_REFS`) names the permitted branches. Each entry sits under `refs/heads/`.

```yaml
git:
  allowed_push_refs:
    - refs/heads/agent/
    - refs/heads/link-fixes
```

The trailing `/` in the first entry allows every branch under it, such as `refs/heads/agent/typos`. The second entry lacks the slash and so allows that one branch only.

Two kinds of push stay off limits whatever the list says. The server always refuses a push that deletes a branch, and one that changes anything other than a branch, such as a tag. Release tagging and branch cleanup therefore need another route than the agent's push.